An unavailable encryption key in Enterprise Frontier Safeguards (EFS) on Claude Models on Google Cloud (Google managed) can stop traffic quickly. EFS is in beta, and a platform can optionally create its own key for the encrypted records. If that key becomes unavailable, requests from the end customers who use it can be refused within about an hour. The refusals can apply to any Claude model, and they can continue until the key works again.